The English language arts reference of Anthropic's `k12-lesson-differentiation` skill limits what a URL fetch accomplishes: "Fetching the lesson completes Step 1 only — it does NOT replace standards grounding." After retrieving a lesson that a teacher linked, Claude is told to continue to Step 2, called "Ground in standards". The file classes skipping Step 2 after a URL fetch as the same critical failure as skipping it for a lesson the teacher uploaded.